**Patch release: definition and shortcuts**

"Patch release" describes a version of self-hosted Claude Managed Agents whose number differs from the installed one only in the third position. Such a release contains no migration, the irreversible database schema change that an upgrade otherwise includes. Installing it therefore needs neither the backup nor the "From" changes, which are the lists of adjustments grouped by the release you are leaving. Kubernetes deployments get one more shortcut: their servers can keep running during the upgrade.